Asking Claude to run a plugin-management script inside its code sandbox can end in a 403 from the Claude Enterprise Plugins API. If network access in that sandbox is restricted, the call is refused because of its origin, which is a different cause from a key that lacks a scope. Issue the same call from somewhere outside the sandbox. The code that identifies this case is `sandbox_egress_restricted`.